**Why the thread helper refuses a turn with a new system prompt**

After Claude's first reply on a message thread (beta), Anthropic's SDK thread helper rejects any turn that alters `system` or `tools`. Both remedies upload the entire conversation in a fresh create request. One builds a new thread from the helper's `params`. The other calls `fork`, then `update` on the fork ahead of its first turn. On Claude Haiku 5.5, Claude Sonnet 5.6 and 5.5, Claude Opus 5.6 and 5.5, Claude Mythos 5.2 and 5.1, and Claude Fable 5.2 and 5.1, existing `thinking` and `redacted_thinking` blocks turn invalid and risk a 400; only the `params` route allows removing them.